# Nine days paused on Docker Compose: a timeline with the Python SDK

Suppose a self-hosted Claude Managed Agents server runs on Docker Compose, and its `.env` leaves `CMA_SANDBOX_WORKSPACE_KEEP` at the default. That variable sets the idle limit for a session's `/workspace` file volume, so the limit here is 7 days.

**Day 0.** An administrator pauses an agent that was pushing to the wrong branches. The pause interrupts running sessions and refuses new work.

**Day 7.** The investigation continues. Idle time can keep counting while an agent is paused, so sessions untouched since day 0 can now be at the limit.

**Day 9.** The team is ready to unpause. The next check after an unpause runs hourly or at a restart, and it can delete any volume that is past the limit. The administrator therefore resets idle time first. The reset is an update session request with no changes, sent to each session that is idle or `paused`. Two timing rules apply to a paused agent: its status must be `paused`, not `pausing`, and the requests go out just before the unpause.

From a terminal that points at the team's own server, the administrator runs this Python code:

```python
client = Anthropic()

for session in client.beta.sessions.list(
    agent_id="agent_local_011CYm1BLqPXpQRk5khsSXrs", statuses=["idle"]
):
    print(session.id, client.beta.sessions.update(session.id).updated_at)
```

The loop lists the agent's idle sessions, calls `update` with only the session ID, and prints each ID next to `updated_at`.

**Right afterward.** Once the other checks before an unpause are done, the administrator sends `POST /v1/agents/agent_local_011CYm1BLqPXpQRk5khsSXrs/unpause` to `$ANTHROPIC_BASE_URL` with the `anthropic-beta: managed-agents-2026-04-01` header. This is a plain HTTP request because the SDK has no method for pausing an agent.